# Defaults in the MCP tunnel stack, and what happens when you override them

An install of the Claude Enterprise MCP tunnel stack runs with several values that nobody typed. Some are simple switches, and two are lists whose default disappears as soon as you write your own.

**Simple values.** `mcp-proxy`, the stack component that connects to your MCP servers, logs at `info` unless `log_level` says `debug`, `warn` or `error`. Its `upstream.tls.include_system_cas` field starts as `false`. Changing it to `true` makes the proxy trust public CAs, plus any CA that you added to the image, when it verifies `https://` routes. An `https://` route needs that change or a CA bundle path in `upstream.tls.ca_file`. The dots in these names mark nested keys, and the fields configure `mcp-proxy`, never a forward proxy. A key that the proxy doesn't recognize keeps it from starting.

On Helm, `gateway.drainSeconds` is the time that a stopping tunnel client gives open calls to end. It is 60 seconds when unset and can't exceed 300.

**Lists that replace their default.** With no `upstream.allowed_ips`, the proxy can reach the IPv4 ranges `10.0.0.0/8`, `172.16.0.0/12` and `192.168.0.0/16`. Your own list stands in for all three, so a server in `172.16.0.0/12` is no longer allowed if you list only `10.0.0.0/8`. Repeat every private range that is still in use.

The Helm chart's egress policy behaves similarly. While `networkPolicy.egress.mcpServers` is empty, the policy allows every pod in the release's namespace. The first entry ends that allowance, and from then on each MCP server that you route to must appear in the list, even one that shares the namespace.